PDF support in the Claude token counting endpoint (`/v1/messages/count_tokens`) covers base64-encoded files only. The PDF requirements are identical to those of the Messages API, but the accepted sources are narrower: a `document` block whose source is `url` or `file` is not supported here and produces an `invalid_request_error`, although the Messages API accepts such blocks. Encode the PDF as base64 to get its estimated token count.